Labeling a claude.ai chat with something like a cost code is possible for users in eligible Claude Enterprise organizations, provided the chat is outside any project. Local and remote sessions can be labeled as well. Code reading chats from the Compliance API needs no null check for these labels, since an unlabeled chat yields `{}` and a labeled one yields key-to-current-value pairs such as `{"cost_code": "CC-4410"}`. The field is `tags`, returned by List chats and by Get chat messages.